**Does TypeScript need a different design?**

*A colleague says waking a self-hosted Claude Managed Agents worker from a webhook is really a Python pattern, and that in TypeScript we'd have to restructure it. True?*

No. The TypeScript SDK follows the same shape, with camelCase option objects. After registering a webhook for `session.status_run_started`, three calls do the job:

- **Verify the delivery:** `client.beta.webhooks.unwrap(body, {headers})`
- **Drain the queue:** `client.beta.environments.work.poller({environmentId, environmentKey, blockMs: null, reclaimOlderThanMs: 2000, drain: true, autoStop: false})`
- **Run each claimed item:** `client.beta.environments.work.worker({workdir}).handleItem({workId, environmentId, sessionId, environmentKey, workSecret: work.secret})`

Acknowledge the delivery first and run the drain as a detached promise, since a session run outlives the webhook delivery timeout. The TypeScript SDK helpers require Node.js 22+, `/bin/bash` at that exact path, and `unzip` and `tar` on `PATH`.